Adam Ward, an Anthropic field marketer, offered one concrete result for his Claude Code sales digest in his article of August 24, 2026. He wrote that his team had recently doubled registrations for an executive dinner in a week. Ward attributed the increase purely to the right reps having the right event in front of them on Monday morning, when the personalized Slack digest arrives.